**Duplicates, orphans and one-sided records in `data-consolidate`**

The `data-consolidate` skill in Anthropic's Claude for Manufacturing plugin names three kinds of mismatch that have no automatic fix. Duplicate keys never have one: Claude is told to surface both rows and let the user say which is real, never picking and never summing. Orphan records, such as a routing for a part the item master does not hold, and genuine one-sided records are treated as questions rather than formatting problems. They are reported with the evidence that bears on which explanation fits.